Two colleagues at a logistics company disagree. One is shipping a server that returns public train timetables to AI tools. The other is shipping one that reads each dispatcher's documents. Do both need a login step?

Under the Model Context Protocol (MCP), authorization is optional for servers, so neither is forced to add it. It is strongly recommended in five cases:

- The server works with user-specific data such as emails, documents or databases.
- You need to audit who performed which actions.
- The server grants access to its APIs that require user consent.
- You are building for enterprise environments with strict access controls.
- You want to rate-limit or track usage per user.

The document server matches the first case, so it should use MCP's OAuth 2.1 authorization. The timetable server matches none today, though it would match the last if the team wanted per-user rate limits.